"Drug Discovery & Clinical" is a group of MCP servers (data source and tool connections) defined in the `start` skill of Anthropic's bio-research plugin. Four entries belong to it, three of them written as `~~` placeholders:

- `~~chemical database`, a bioactive compound database
- `~~drug target database`, a drug target discovery platform
- ClinicalTrials.gov, a clinical trial registry
- `~~clinical data platform`, for clinical trial site ranking and platform help